`claude-haiku-4-5` needed special handling in the eval-audit-and-sweep skill's sweep guide. As of early 2026, according to that guide, it did not accept adaptive thinking, so its "thinking on" cell used this setting:

```
{"type": "enabled", "budget_tokens": 4096}
```

It also had no effort parameter. Effort went only to the Sonnet and Opus models in the grid (`claude-sonnet-4-6` and `claude-opus-4-7`), sent at the top level:

```
output_config: {"effort": ...}
```

A `max` effort level existed but was model-specific, then Opus 4.6 only, so the guide left it out unless the user asked.